**How to get a tax estimate from Claude with the Aiwyn Tax plugin**

Aiwyn Tax, previously named Column Tax, is a Claude marketplace plugin for estimating federal and state taxes. It relies on Aiwyn's tax engine for the estimate. The workflow that its listing describes is short.

1. **Find the plugin.** Its marketplace page is titled "Aiwyn Tax (formerly Column Tax)" and has an "Add to Claude" link, which opens in a new tab.
2. **Give Claude your tax documents.** W-2s are the example that the listing offers.
3. **Receive the result.** What comes back is a 1040 PDF.

As an example, a person who has W-2s can add the plugin, give those W-2s to Claude, and get a 1040 PDF back. The listing calls the outcome an estimate, and it covers both federal and state taxes.

The plugin supplies nine tools, listed by these exact names:

- `check_tax`
- `calculate_tax`
- `tax_years`
- `tax_jurisdictions`
- `tax_namespace_schema`
- `tax_namespaces`
- `tax_simple_return`
- `generate_tax_pdf_tool`
- `generate_uuid_v5`

The user's part in the described workflow is to provide the documents. The listing states the exchange in one sentence: "Give Claude your tax documents (e.g. W-2s) and get a 1040 PDF back."